**Why a quarterly review falls behind agentic systems**

Systems that change faster than a governance process can document new risks cannot be governed by a risk register, an organization's record of its risks, that is reviewed once a quarter. The remedy proposed in "Zero risk isn't the job: a CISO's guide to agentic AI" is automation, with one possibility being an agent integrated into the security review process. Author Jason Clinton, Deputy CISO at Anthropic, lists this first among the lessons from running Anthropic's Governance, Risk, and Compliance agents, under the heading "Take the risk register first."